**I blocked a big folder from Claude Code's sandbox, but one subfolder has to be readable. Can I make an exception without unblocking everything?**

Yes, with `sandbox.filesystem.allowRead`. It takes an array of path strings, is unset by default, and re-opens reads for particular paths inside an area that `sandbox.filesystem.denyRead` blocks or that Claude Code hides by default.

```json
{
  "sandbox": {
    "filesystem": {
      "denyRead": ["~/"],
      "allowRead": ["~/work"]
    }
  }
}
```

Here the home directory is restricted and `~/work` is opened again. A broad allow doesn't override a narrower deny, though. If a `denyRead` entry, exact or wildcard, falls inside a wider `allowRead` directory, sandboxed commands still can't read it. Adding `~/work/secrets.txt` to `denyRead` would keep that file blocked.